A fitness studio's iPhone app shows a banner reading "small groups in progress," and Mei, its developer, notices that it stays up long after the groups have ended. Her app needs to hear when the state changes. The Zoom plugin's breakout rooms reference shows how the Zoom iOS Meeting SDK reports this: a class adopts `MobileRTCMeetingServiceDelegate` and implements `onMeetingBreakoutRoomStatusChanged:`, which receives a `MobileRTCBreakoutRoomStatus`. The three values shown are `MobileRTCBreakoutRoomStatusNotStarted`, `MobileRTCBreakoutRoomStatusStarted` and `MobileRTCBreakoutRoomStatusClosed`. Mei can show her banner in the started case and hide it in the closed case, in place of the log lines below.

```objc
@interface MyDelegate : NSObject <MobileRTCMeetingServiceDelegate>
@end

@implementation MyDelegate

- (void)onMeetingBreakoutRoomStatusChanged:(MobileRTCBreakoutRoomStatus)status {
    switch (status) {
        case MobileRTCBreakoutRoomStatusNotStarted:
            NSLog(@"Breakout rooms not started");
            break;
        case MobileRTCBreakoutRoomStatusStarted:
            NSLog(@"Breakout rooms started");
            break;
        case MobileRTCBreakoutRoomStatusClosed:
            NSLog(@"Breakout rooms closed");
            break;
    }
}

@end
```